# Anatomy of an approved spend limit increase request

A spend limit is a cap on metered spend for one scope and one period. When a member's pending request for a higher cap is accepted through the Claude Admin API's Approve Spend Limit Increase Request endpoint, the HTTP 200 reply is the request object itself: `type` reads `"spend_limit_increase_request"` and `status` reads `"approved"`. Nine more top-level fields accompany these two.

**Identity and timing.** `id` identifies the request, `created_at` and `resolved_at` are date-times, and `period` is daily, weekly or monthly.

**People.** `actor` is whoever submitted the request, and `resolved_by` is whoever approved or denied it. A user in either position is an object with `"type": "user_actor"`, a `user_id` of the form `user_...`, and the fields `name`, `email_address` and `deleted`. `resolved_by` may instead be a scoped Admin API key acting for the organization.

**Manner of resolution.** After an approve call, `resolution` is `{"type": "decision"}`. The other variant, `auto_approval`, marks requests approved automatically under the organization's auto-approval setting.

**The configured limit.** `spend_limit` has `"type": "spend_limit"` together with `id`, `amount`, `auto_raise`, `created_at`, `currency`, `is_enabled`, `period`, `scope` and `updated_at`. Its `scope` states what the limit applies to. For a per-user limit it names the member:

```json
"scope": {
  "type": "user",
  "user_id": "user_01WxYzAbCdEfGhJkMnPqRsTu"
}
```

**The effective limit.** `spend_summary` is a per-member report row showing the limit in effect for a period and the spend so far. Both `spend_limit` and `spend_summary` are nullable.